**Decision Guide: Is Prompt Caching Right for Your Claude API Workload?**

Prompt caching is a feature of the Claude API that lowers the cost of text generation and speeds up responses. It does so by keeping the computational work from one request and reusing it when later requests contain the same content. Three questions help decide whether it fits an application.

**Does the same content appear in more than one request?**
If every request carries new material, prompt caching will not help, because it is only beneficial when you send the same content repeatedly. When content does repeat, requests that use the cached content execute more quickly, and you pay less for the cached portions.

**How often does that content recur?**
Occasional repetition is a weaker case. Prompt caching is most effective when the same content appears extremely frequently in your requests.

**Does the workload match a pattern where caching works best?**

| Workload | What repeats | Fit |
|---|---|---|
| Document analysis, such as asking many questions about one large report | The large document | Strong |
| Iterative editing, such as refining specific aspects of one draft | The constant base content | Strong |
| Summarizing a different article on every request | Nothing | No benefit |

A research tool that sends one long document with each of twenty questions belongs in the first row. A writing assistant that adjusts the tone and then the introduction of the same base text belongs in the second. A pipeline that processes each document once has no repeated content for the cache to serve.